Owning a bucket does not always mean being free to edit it. For the bucket that Anthropic writes to under the beta Enterprise Frontier Safeguards program for Claude, the single permitted change is adding your team's response files. Even that is allowed only when the bucket is one that receives Safety Cases for your organization to review. Keep unrelated files out of it, and leave the other objects untouched.